The "Web-Specific Issues" table in the Zoom plugin's Video SDK troubleshooting reference includes WebRTC issues and performance issues. WebRTC issues may come from browser incompatibility, and the solution given is to check browser support. Performance issues may come from too many video streams, and the solution is to reduce participants or resolution. The Zoom plugin is a partner-built Claude plugin for planning, building and debugging Zoom integrations.